The Zoom Meeting SDK for Linux is described in the Zoom plugin's `meeting-sdk/linux` skill as a "C++ library optimized for headless server environments". Headless operation means that no GUI is required, which the skill presents as a fit for Docker and cloud deployments. The skill also calls the SDK Docker-ready, with pre-configured Dockerfiles for CentOS and Ubuntu.